Google Workspace notifications were at the center of one case in Anthropic's Doppel case study. Routine notifications were being flagged as malicious across customer mailboxes because Doppel's classifier leaned too heavily on a mismatch between the sender and the name in the signature. Doppel's self-healing loop, which diagnoses detection failures and proposes fixes, suggested a change to the rubric, checked that it generalized and scored it against the evals. The patch was ready within hours of the initial miss, and the customer did not have to act.